A customer whose Claude Platform organization is billed directly by Anthropic can have Anthropic also bill the Claude usage that takes place inside a supported Claude Marketplace product. The mechanism is called linked billing and is in beta. Omni Analytics, the AI analytics platform powered by Claude, is a product that supports it, and the customer makes the link to its organization within Omni Analytics.